**`CLAUDE_CODE_DISABLE_NONESSENTIAL_TRAFFIC` and gateway spend amounts**

Setting `CLAUDE_CODE_DISABLE_NONESSENTIAL_TRAFFIC` on developers' machines doesn't stop Claude Code from fetching spend-limit dollar amounts. Claude Code gets those amounts with a separate request to the Claude apps gateway and sends it even when the variable is set. Versions before v2.1.295 behaved differently: they skipped the request when the variable was set, so `/usage` and the status line showed the percentage and the reset date with no dollar amounts.